Public scores for a newly released model reveal little about how it will handle a particular scientist's tasks. A personal, repeatable benchmark answers that question within minutes, and it pairs with a plan, made ahead of time, for what to do once a model proves better. Claude Academy's beta course AI Fluency for Scientists teaches both under the title "Set benchmarks for the progress that matters to you."